**Q: The dependency's repo has plenty of releases, yet Claude Code says it "has no git tag satisfying" my range. What is it looking for?**

It looks for tags in a specific format. The Claude Code plugin error `... has no git tag satisfying <range>` means the dependency's repository contains no tag matching `<name>--v*` whose version falls in the range. The pattern is the name, two hyphens, a `v`, and then the version, so a dependency called `formatter` needs tags that begin with `formatter--v`.

First check whether the upstream project tags its releases with that convention. If it does and none of those tags fit your range, relax the range so that an existing tag satisfies it.